If a customer-managed key (CMEK) gets revoked or disabled, Anthropic usually sends an email, and the platform determines the recipient. On Claude Platform, it goes to members of your organization who can manage encryption keys. On Claude Platform on AWS and on Claude Models on Google Cloud (Anthropic managed), it goes instead to the person who completed the organization's setup. A CMEK is the encryption key you hold in your own key management service.